A French footwear and apparel seller has three demands for his translated store: one recurring word must always come out the same way, his product names must never be translated, and German shoppers need sizes they recognize. Reversia's glossary, a set of merchant-defined rules passed to Claude when it translates a Shopify store, covers all three. First, merchants can force specific term translations, for example always rendering "vestiaire" as "wardrobe" in English. Second, they can exclude brand and product names from translation so those names stay unchanged across every language. Third, they can add free-form natural language instructions, such as "Adapt shoe size conventions for the German market" or "Translate in a modern, accessible tone for urban 20–40 year-olds." Reversia injects these rules into Claude's prompt context at translation time.